**Q: I administer our company's Claude account and want voice mode off for everyone. Will that break dictation? A few colleagues rely on it.**

Dictation will keep working. On Team and Enterprise plans, someone with the Owner or Primary Owner role can disable voice mode, Claude's two-way spoken conversation feature, for the organization under Organization settings > Capabilities. The setting leaves both dictation (speech converted to text for prompts) and read aloud switched on.

One side effect may matter to your developers: turning off voice mode also disables voice calls in Claude Code. If you don't hold either of those two roles, an Owner or Primary Owner needs to make the change.